Organizations differ in their security requirements, technology stacks and threat models, so one built-in set of rules for discarding false positives (findings that turn out not to be real vulnerabilities) may not fit each of them. To adapt automated security review to a specific environment, the Claude Code Security Reviewer GitHub Action, published at anthropics/claude-code-security-review, accepts custom filtering criteria. The workflow input that carries them is named `false-positive-filtering-instructions`, and its value is the path to a text file:

```yaml
  with:
    false-positive-filtering-instructions: .github/false-positive-filtering.txt
```